The output template of the legal-clinic memo skill, in Anthropic's claude-for-legal repository, begins with a banner placed above the memo title. Its text reads:

```
AI-ASSISTED SCAFFOLD — THE ANALYSIS IS YOURS TO WRITE
Every [RESEARCH NEEDED] and [STUDENT ANALYSIS] block is a prompt, not
a placeholder to delete. The thinking happens when you fill them in.
```

`[RESEARCH NEEDED]` blocks state which law the student must find, and `[STUDENT ANALYSIS]` blocks mark where the student applies the rule to the facts.